# Five wrong assumptions about the Claude API Rust SDK

Each claim below sounds plausible for the `anthropic` crate, which is in beta, and each is mistaken.

**"Any builder will find my cloud credentials."** Only a platform's `Client::from_env()` and `ClientBuilder::from_env()` discover the default AWS or Google credentials. `Client::builder()` makes no attempt to look them up.

**"Amazon Bedrock is a single module."** There are two under `anthropic::platforms`: `bedrock_mantle` and `bedrock`. The model can decide between them. One that is offered only on `bedrock-runtime`, as Claude Opus 5.6 is, needs `bedrock`.

**"Retrying is up to me, and the message tells me what went wrong."** The SDK repeats failed requests without help from the application. For errors that reach your code, decide by the `CallError` variant and, for an API error, by `kind()`. Message wording is never the thing to match.

**"`kind()` is as precise as it gets."** An API error also exposes `error_code()`, which identifies a specific failure through `anthropic::error::ErrorCode`. This test recognizes an enforced spend limit:

```rust
error.error_code() == Some(&anthropic::error::ErrorCode::EnforcedSpendLimitReached)
```

**"The reply's text is all the history I need."** That fails with compaction, a beta context management feature whose replies can include compaction blocks. `message.text()` leaves those blocks behind. Declare the request with `let mut params`, lend it to the call, and append the entire message:

```rust
let message = client.beta().messages().create(&params).await?;
params = params.add_message(message);
```

Here `params` is the `MessageCreateParams` from `anthropic::types::beta::messages`, with compaction already configured.